**Knowing what a destructive git command would discard**

Uncommitted work can be lost when a command like `git reset --hard` runs. So that a review of such a command is informed about what is being reset, the current git status of the repository is shown to the reviewer first. Here the reviewer is a classifier rather than a person: Anthropic added this step, checking git status before destructive git actions, to auto mode in Claude Code, which routes tool calls through that classifier.